# The Federation endpoints of the Claude API

Within the Claude API's beta organization reference, Federation is a set of 13 endpoints. They act on three kinds of object, and the count breaks down as five, five and three.

**Federation issuers** have five operations: create, list, get, update and archive. Their paths begin with `/v1/organizations/federation_issuers`.

**Federation rules** have the same five operations: create, list, get, update and archive. Their paths begin with `/v1/organizations/federation_rules`.

**Federation rule workspaces** have three operations: add, list and remove. These paths are nested beneath an individual federation rule, so they also start with `/v1/organizations/federation_rules`.

## One credential requirement for all 13

Authentication does not vary from one Federation endpoint to another. Each call must carry an OAuth access token, and that token must have the `org:admin` scope. Admin API keys are not accepted by any of the 13 endpoints. The requirement covers the list and get operations in the same way as the operations that create, update, archive, add or remove.

## Where the token comes from

A suitable token can be obtained by either of two routes. The first is a login command that requests the scope by name:

```
ant auth login --scope org:admin
```

The second is a workload identity federation rule. Workload identity federation is abbreviated WIF. With either route, the token has to be an OAuth access token that holds `org:admin`. The reference entry for every Federation endpoint points readers to a guide titled "Manage WIF with the Admin API".